A DMCA takedown notice carries a statement under penalty of perjury that the sender may act for the owner of the exclusive right, so the identity and authority of the signer matter. Claude is instructed to establish which person sends the notice, which party that person represents, and whether the authority to send exists. That instruction is the fifth step of send mode, started with `/ip-legal:takedown --send`, in the takedown skill of the claude-for-legal ip-legal plugin.